Errors under the Claude API restrictions for Claude Managed Agents (beta) do not all apply everywhere yet: some reach cloud sandboxes with `limited` networking in stages. As a result, a call that succeeds from sandbox code today might still be one that has to move out of the sandbox. The API accepts many affected calls before December 14, 2026, and that date is the one by which developers should have moved them.